Rule R3, "Text access: same text, different scaffolds", is described in Anthropic's `k12-lesson-differentiation` skill as the foundational differentiation principle for English language arts. It says: "All three tiers work with the same grade-level text. Text complexity is not adjusted — access to the text is." The three tiers serve students below, at and above proficiency level. The rule's reasoning is that handing below-level students an easier text closes off grade-level engagement rather than building toward it.